Ondrej Romancov, Duvo's Head of Product Engineering, described how the Claude Agent SDK changed the design of the company's enterprise operations agents. "Before the SDK, critical context disappeared between agent handovers," he said. "Now we run one capable agent per job with access to all the tools it needs. Context stays intact across the entire operation." The SDK is a collection of tools for building agents on top of Claude Code.